Priya runs operations for a regional bakery chain and has drafted a plan to move every shop to a new ordering process at once. A colleague mentioned a Claude add-on for rethinking how big a plan should be before signing off on it, and she wants to know what to look for and who made it.

The match is "What If the Scaler Built This", a plugin listed in the Claude marketplace on claude.com. Its maker is Lex from SigmaStudioz. The plugin includes one item, a skill named what-if-the-scaler-built-this. It fits her question because the listing describes its purpose as changing the scale before committing. To get it, Priya can open https://claude.com/marketplace/plugins/what-if-the-scaler-built-this and select "Add to Claude", which opens in a new tab.